**How the agent learns what a client-run tool produced**

An agent in Claude Managed Agents learns what a custom tool produced from a result event that the client sends to the session. The event pairs the ID of the tool call with the tool's output. Order matters: read `evaluated_permission` on the call, confirm it before running the tool if it says `ask`, and skip both running and replying if it says `deny`. In the Go SDK (beta), the result is a `BetaManagedAgentsUserCustomToolResultEventParams` value passed to `client.Beta.Sessions.Events.Send`.

```go
result := &anthropic.BetaManagedAgentsUserCustomToolResultEventParams{
    CustomToolUseID: "sevt_abc123",
    Content: []anthropic.BetaManagedAgentsUserCustomToolResultEventParamsContentUnion{{
        OfText: &anthropic.BetaManagedAgentsTextBlockParam{Text: "Lint found 3 warnings."},
    }},
}
_, err = client.Beta.Sessions.Events.Send(ctx, session.ID, anthropic.BetaSessionEventSendParams{
    Events: []anthropic.BetaManagedAgentsEventParamsUnion{{OfUserCustomToolResult: result}},
})
```